**PDF support in three steps**

PDF support in the Claude API, available on all active models such as `claude-opus-5-6`, handles a document in this order:

1. **Extraction.** The system turns each page into an image and supplies the page's extracted text alongside it.
2. **Analysis.** Claude examines the text and the images together.
3. **Response.** Claude uses the PDF's contents in its answer if they are relevant, and it can draw on textual and visual content alike.